**If a hook approves the plan for me in Claude Code, is the result identical to clicking through the dialog?**

Not entirely. When a `PermissionRequest` hook allows `ExitPlanMode`, the tool Claude calls to ask to proceed with a finished plan, Claude Code leaves plan mode and goes back to whichever permission mode you had before entering it. Where the dialog would have been, the transcript reads "Allowed by PermissionRequest hook". The difference is in what happens to the conversation. The approval dialog can clear context and begin a fresh implementation session, and the hook can't do that. Approval by hook always continues in the current conversation, so if you rely on the clean-context option, you need the dialog.